# Anatomy of a plugin record in the Plugins API

A plugin is a package that extends Claude for the members of a Claude Enterprise organization, and the Plugins API describes each one as a JSON object. List responses wrap these objects in a `data` array beside a `next_page` token. The fields fall into groups:

| Group | Fields |
| --- | --- |
| Identity | `type` (`"plugin"`), `id` (prefixed `plugin_`), `name`, `display_name`, `description` |
| Versions | `served_version_id`, `served_version_pinned`, `latest_version_id`, `manifest_version` |
| Origin | `owner`, `marketplace_id`, `created_by` |
| Installation | `organization_installation_preference`, `organization_installation_preference_inherited` |
| Scan | `content_scan`, holding `status`, `assessment` and `reason` |
| Contents | `components`, each with `type` (such as `skill` or `mcp_server`), `name` and `description` |
| Other | `reach`, `created_at`, `updated_at` |

The version group needs careful reading. Consider this excerpt:

```json
{
  "name": "sales-toolkit",
  "served_version_id": "pluginver_01Km7tL4pR9xF5sU2zV3jP6q",
  "served_version_pinned": true,
  "latest_version_id": "pluginver_01Jd5sK2nQ8wE4rT6yU1iO3p"
}
```

Here the pin flag is `true` and the two IDs differ, so `sales-toolkit` is held at an earlier version. The newer version exists in storage, but members do not receive it.

Python code rarely handles `next_page` itself. With an Enterprise Admin API key in `ANTHROPIC_API_KEY`, the Python SDK requests further pages as the loop advances:

```python
import anthropic

client = anthropic.Anthropic()

plugins = client.organization.plugins.list(owner_type="organization", limit=20)

for plugin in plugins:
    print(f"{plugin.id}: {plugin.name}")
```

The call covers the organization's own marketplaces (the containers that hold plugins) and returns the newest plugins first. The value `limit=20` is the page size, not a cap on the total. The Plugins API is limited to Claude Enterprise organizations; Claude Console organizations and organizations with HIPAA readiness enabled cannot use it.